A system prompt in the Claude API is a piece of text that customizes how Claude responds to user input. A developer uses it to shape three things: Claude's tone, its style and its approach to a request. With no system prompt, Claude gives generic answers. With one, the answers can be fitted to a specific use case, such as a math tutor chatbot that guides students toward a solution instead of handing it over.